An airport operator has three teams talking to Claude: gate announcements in C#, baggage inquiries in Go, and lounge bookings in Java. Each builds a generic message and then fills in who is speaking.

In the SDK major versions for Claude API version `2026-10-21`, `MessageParam` is a union with one type per role. The type or factory method picks the role, and no role field is set.

C# v13 names the role's class, which converts implicitly to the union. `new UserMessageParam("Hello, Claude")` is a shorter equivalent.

```csharp
Messages = [new UserMessageParam { Content = "Hello, Claude" }],
```

Go v2 fills the field for the role and leaves `Role` out, since each type marshals its own:

```go
anthropic.MessageParam{OfAssistant: &anthropic.AssistantMessageParam{
	Content: blocks,
}}
```

Java v3 removed `MessageParam.builder()` and `toBuilder()`. Call `ofUser`, `ofAssistant`, or `ofSystem`:

```java
MessageParam message = MessageParam.ofUser("Hello, Claude");
```